Looping over eighty Slack channels to give Claude the same brand style repository seemed wasteful to the developer at a chain of climbing gyms. Everyone in the company should be able to use it anyway.

One attachment covers this. The repository is part of a Claude Tag Bundle, a named set of access, and a Bundle can be attached to the whole workspace. The developer gets the workspace's `slws_` ID from List Slack Workspaces and sends it in Python:

```python
import anthropic

client = anthropic.Anthropic()

target = client.beta.organization.claude_tag.bundles.targets.create(
    "capp_011CZkZjLP1cWxj5EtMmdgbq",
    target={
        "type": "slack_workspace",
        "slack_workspace_id": "slws_011CZkZnWa7xPc3uJfZe5LgT",
    },
)
```

A Bundle attached to a workspace also reaches its channels, including public ones. That suits a style guide, while sensitive Bundles belong only in private channels. The Claude Tag API is a beta limited to Claude Enterprise organizations, and this call needs the `write:claude_tag` scope.